Running pods of a Claude Enterprise MCP tunnel on Argo CD can be handed a certificate that the tunnel doesn't trust when setup runs again later. Installs that use the "Your own CA" option, where the engineer creates the certificate authority, guard against this with one chart value and a second sync. Once the first sync is done, add `setup.skip: true`, sync once more, and continue when the pods are Ready.